**Q: Our Enterprise org still has the classic side panel in Claude in Chrome. I repeat the same clicks on one website over and over. How do I teach Claude the routine?**

Record yourself doing it, and Claude learns to repeat the steps. In the classic side panel of the Claude in Chrome extension:

1. Click the record icon in the extension panel.
2. Carry out the steps that Claude should learn.
3. Stop the recording when you're done.
4. Save the workflow as a shortcut so that you can use it later.

This suits repetitive browser tasks that follow an identical pattern every time. The classic side panel is the only place with recording, so a side panel that runs as a Claude Cowork session doesn't offer it.